**`stop_reason` on an async compaction response**

`stop_reason` tells a program whether a background compaction request on the Claude Messages API produced a summary. The feature is in beta (header `compact-2026-09-04`) and summarizes a conversation while new turns continue. The test matches the regular compaction loop: only `"compaction"` means a block came back. With any other value, the history is left untouched. The request then no longer counts as pending, so another one may be started.

```python
# Python SDK; sent = number of messages the compaction request held
def swap_in(history, summary, sent):
    if summary.stop_reason == "compaction":
        history[:sent] = [{"role": "assistant", "content": summary.content}]
```